**We handle a safety-check `session.error` just like a refusal and wait for the scripts to finish. Is that correct?**

No, the two differ. In Claude Managed Agents (beta) with async tools, a refusal is a stop, and the agent's scripts stay open after it on the primary thread. A `session.error` event that ends the turn because of a safety check by Anthropic isn't a stop. The server ends the thread's scripts and closes their calls, even calls that wait on you.

Each closed call gets a result with `is_error` set to `true`: `user.custom_tool_result` for a custom tool, `agent.mcp_tool_result` for an MCP tool, or `agent.tool_result` for a built-in tool. A worker in a self-hosted sandbox can still run a call that the server closed.